Before approving Claude for a drone-survey reporting tool, the lead architect wants to know how far the team can get while staying in C#. Their code already talks to chat models through Microsoft's .NET interface and lets models call C# functions. The fallback plan is a small side service in another language.

Anthropic publishes an official C# SDK for the Claude API, and it reaches beyond plain Messages API calls in two ways that matter here. First, it integrates with `IChatClient` from Microsoft.Extensions.AI, and that integration includes function invocation, so it matches the pattern the survey tool already uses. Second, it supports Managed Agents from C#.

The architect's review should record one condition: Managed Agents support in the C# SDK is in beta. Neither the `IChatClient` route nor Managed Agents calls for leaving C#.